Zero data retention (ZDR) that a company offers its end customers applies to the requests of eligible customers on the models that the company's terms cover. It has a limit: the user profiles themselves aren't covered. A user profile is what you create for an end customer, and its ID is what you send on that customer's requests. An end customer's requests can therefore run under ZDR while the customer's user profile remains outside it.